**Q: What does `No LLM gateway` mean on a Claude Code background session? Every request from it fails, and my gateway itself looks healthy.**

The message means this session never received your gateway's `ANTHROPIC_BASE_URL`, which is why its requests fail. Claude Code held the value back because you dispatched, woke, or restarted the session from a directory other than the folder named in the message.

Two typical triggers are dispatching into a repository with `@<repo>` from agent view (the research-preview screen opened with `claude agents`) and waking a stopped session by running `claude attach` from a different directory. The repair depends on where your gateway is configured, either exported in your terminal or set in a project's settings, and both fixes end with `claude respawn <id>`.